Reading Claude for Government usage and estimated cost from a script is the job of the Analytics API. That API, or the beta Breakdown tab on the Analytics page, is also the route when more than 100 users must be listed. The 100-user cap applies both to the Top users table and to its CSV export, though the exported file carries two extra fields per person: user ID and account status.